**Q: I'm new to the Zoom Video SDK and get "Session not found" when I try to join. I assume my SDK Key is wrong, so should I go check my credentials?**

Probably not first. The Video SDK troubleshooting reference in the Zoom plugin, a partner-built Claude plugin in anthropics/knowledge-work-plugins, attributes "Session not found" to a possible topic mismatch. Its solution is to verify that the topic matches exactly, so compare the topic value used in the failing join with the topic of the session you want. Invalid SDK credentials are listed under a different join error, "Auth failed", where the advice is to check the SDK Key and Secret. For "Session not found", start with the topic.